**Q: I clicked "Export Data" in our Claude Team organization settings and nothing downloaded. Did it fail?**

Probably not, because the file isn't delivered at the moment you click. For a Claude organization data export on a Team or Enterprise plan, the export is processed first, and then you, as Primary Owner, receive a download link by email. A small delay while the export is generated is normal.

The message goes to the email address associated with your Claude account, so check that inbox. When the link arrives, use it promptly: it expires 24 hours after it's created and may work only once.